**Q: Which role values can I actually send when managing members of a Claude Enterprise organization through the API?**

Two: `user` and `managed`. Claude Enterprise (claude.ai) organizations have a role set of their own, and those are the only roles in it that the API can assign. The list you may know from Claude Console organizations (`user`, `claude_code_user`, `developer`, `billing`, `admin`) describes Console only and doesn't transfer. If one tool serves both kinds of organization, keep two lists of allowed roles and pick by organization type. The credential differs as well: Enterprise member and invite calls use a scoped key that the primary owner creates in claude.ai, not an `sk-ant-admin` key.